`/code-review` in Claude Code has an `ultra` option, a cloud review that requires a claude.ai account. Since version 2.1.172, the option stays visible even when the user isn't signed in to claude.ai, and it comes with an explanation of the account requirement. The same release stopped promoting the `/loop` command in remote sessions, because pending loops there don't keep the container alive.